Spending $716 USD on a run rather than $236 USD did not find planted defects measurably better in one Anthropic comparison. The pricier option averaged an F1 of 0.847 and the cheaper one 0.850, a gap of 0.3 points whose 95% interval spans 1.5 points behind to 1.0 ahead for the pricier model. Both ran at `high` effort with no subagents on the internal defect-search benchmark on Claude Managed Agents. The $236 USD model was Claude Opus 5.5, and the $716 USD model was Claude Fable 5.1.